**Do we have to get our identity team to flatten our tokens? The user ID sits at `profile.id`, and I was told self-hosted Claude Managed Agents only reads top-level claims.**

No flattening is needed. By default the server identifies the caller by the `sub` claim and reads groups from the `groups` claim, but both are configurable in the `auth.issuers` entry. When `subject_claim` or `groups_claim` starts with `/`, the server treats it as a JSON Pointer, a path into nested claims.

```yaml
# inside one auth.issuers entry
subject_claim: /profile/id
groups_claim: /profile/teams
```

One side effect applies here. With a subject claim other than `sub` or `oid`, agent tokens omit `actor_sub` and `actor_iss` while `stable_subject` keeps its default of `false`.